`/claude-api hillclimb` iteratively improves a Claude-powered app against a fixed eval, and it settles the goal first because the loop behaves differently for each one. Four goals are offered:

- Raise the headline metric, recommended when the eval is new and the score has obvious room.
- Cut cost per request, holding the headline metric within noise of baseline.
- Cut latency, under the same hold on the headline metric.
- Move to another model and recover the headline metric on it.